# Worked example: resolving `crossSessionInbound` across Claude Code settings files

Claude Code's `crossSessionInbound` setting takes `"accept"`, `"hold"`, or `"refuse"` for messages arriving from other sessions, and any settings file can carry it. Suppose a repository's shared `.claude/settings.json` contains:

```json
{
  "crossSessionInbound": "refuse"
}
```

Claude Code takes the first value it finds among managed settings, the `--settings` flag, and user settings, in that order. Project files may then tighten that value but never loosen it. The cases below apply to v2.1.361 and later.

1. **Nothing else sets the key.** The project's `refuse` replaces the per-message default.
2. **User settings say `accept`.** The shared file is stricter and nothing displaces it, so messages are refused.
3. **`--settings` says `accept`.** A flag that sets the key takes the shared file out of play, so messages are delivered.
4. **Managed settings say `accept`.** The shared file again does not apply. The exception is the Windows HKCU registry, which users can write to: a managed value from there leaves the project's `refuse` standing.
5. **A `.claude/settings.local.json` that git doesn't track says `accept`, and user settings say `hold`.** Claude Code ignores the key in both project files, which leaves the user's `hold`.
6. **Managed settings say `accept` and `.claude/settings.local.json` says `hold`.** A stricter local value applies even over managed settings and `--settings`, so messages are held.

Older releases behaved differently. Before v2.1.361, a `hold` or `refuse` in `.claude/settings.json` could not be overridden by any other source to let more messages through.